# Worked example: reading a storage failure in Claude for M365

Claude for M365 keeps chat history in the browser storage of the webview that Office provides, including IndexedDB databases. Suppose one user meets three storage problems in a week. Each produces a metric, a labeled count sent to Anthropic.

**Monday: a database refuses to open.** The metric carries the browser's family and its major version. A page that stops using a database until it reloads gets the same pair. Milder cases carry only the family: a database that is created, opens slowly, or opens without its tables, and a failed operation on saved chat history.

**Wednesday: the browser cannot copy a conversation into storage.** Two memory figures accompany this metric. One is the device's RAM, rounded as the browser rounds it. The other is the memory limit for the add-in's scripts, given in 1 GB bands.

**Friday: the browser refuses to save a chat for lack of room.** A metric reports how much the add-in has stored in the browser, as a broad range and not an exact figure. Storage byte counts are absent from every metric.

Now assume the user signs in with a Claude account and the organization's Claude settings turn off third-party analytics. Once the add-in has loaded those settings, error reports and most usage events stop, though anything from before that point, such as sign-in events, may already have gone out. All three metrics above are still sent, because the setting does not stop metrics to Anthropic. Had the organization managed the add-in from the Enterprise Admin Console, the setting would not apply to this member at all.